Net-45 is the compromise worth requesting when a Fortune 500 vendor agreement sets Net-60 payment terms, and the other side may agree, especially for recurring work. The term earns a yellow label, not red: it runs longer than the standard Net-30 but is common in large enterprise procurement templates. The user should also hear that such templates often leave no room to negotiate payment terms in a first engagement. This guidance is the Good example in the gotchas file for the contract-review skill of Anthropic's Small Business plugin.